# How sign-in changed in Claude for Government in September 2026

Claude for Government can hand sign-in to an identity provider through single sign-on (SSO), configured with OIDC or SAML. A tenant holds one or more organizations, and tenant administrators manage it in the tenant portal. Three September 2026 releases reshaped how people get in.

**Web sign-in.** Release 2026.09.22.1 removed the **Choose sign-in** page for tenant administrators and Primary Owners. **Email me a sign-in link** moved beneath the form for the work email, and **Continue** began leading directly to SSO when the tenant has it set up.

**App sign-in.** The same release routed a Claude Desktop sign-in through the identity provider when it comes right after another app sign-in in the same browser, so the member may be asked which account to use. The device sign-in approval page also started naming the application that asked to sign in, and warning when the request came from a network address different from the browser's.

**Checks on the SSO configuration.** Release 2026.09.15.1 added more checks of the identity provider's signing certificate when SAML SSO is saved. Release 2026.09.16.1 added a comparison of the Issuer with what the provider publishes when OIDC SSO is saved. It also put a Test sign-in button in the Single sign-on settings on the tenant portal's Identity and access page, where a tenant admin can try their own sign-in through the provider.

**Former administrators.** Release 2026.09.15.1 changed the outcome of removing a tenant admin who is not yet in an organization. That person lost the ability to request an emailed sign-in link, and the sign-in routing rules place them at their next single sign-on, as with any other member.